**What are the common ways to name an Agent Skill badly, assuming the characters are all valid?**

Watch for three pitfalls. The first is vagueness: `helper`, `utils` and `tools` give no hint of what the Skill does. The second is being overly generic: `documents`, `data` and `files` point at a broad subject without naming an activity. The third shows up only across a collection, when names follow inconsistent patterns, for example `testing-code` sitting beside `pdf-processing` and `analyze-spreadsheets`. Each of those three names is fine alone, but together they use three styles. The reserved words `anthropic` and `claude` are also not allowed in a name. To repair a weak name, say what the Skill does: `data` might become `analyzing-spreadsheets`, and `files` might become `processing-pdfs`.